**Terminal variables for Compose commands**

`ANTHROPIC_BASE_URL`, `ANTHROPIC_API_KEY`, and `ANTHROPIC_AUTH_TOKEN` must be unset in the terminal where you run Compose commands for a self-hosted Claude Managed Agents stack. Compose otherwise passes their values to the server, which uses them for model calls. `COMPOSE_FILE` lists every file when the stack has extra Compose files, `docker-compose.yml` and any `docker-compose.override.yml` included. `COMPOSE_PROJECT_NAME` carries a custom project name, if the stack has one.

```bash
unset ANTHROPIC_BASE_URL ANTHROPIC_API_KEY ANTHROPIC_AUTH_TOKEN
export COMPOSE_FILE=docker-compose.yml:docker-compose.egress.yml
```